**Q: More advice is better, right? I was thinking of having the executor check in with Claude's advisor after every tool result.**

That spends calls where they add little. With the advisor tool (beta), where a faster executor model consults a stronger advisor model, most of the value comes from the first call, made before the approach crystallizes. Anthropic's suggested timing block scales the guidance to the task:

- On tasks longer than a few steps, call at least once before committing to an approach and once before declaring done.
- On short reactive tasks, where the tool output just read dictates the next action, there's no need to keep calling.

If a command's output names the one line to fix, the executor can simply fix it. For coding tasks, the suggested prompt aims at around two to three calls each.